Ending a Claude Pro, Max, or Ultra plan that was started in the Android app finishes in Google Play, whose prompts complete the cancellation. The way there starts at the bottom of the app's side menu, where a gear, the user's initials, or their photo appears. Tapping it shows "Billing", and the entry to pick next in Claude for Android is "Manage subscriptions".